**Moving from the first batch of profiles to the next**

Lukas is a student intern writing his first script against the Claude API. He has the first batch of his organization's user profiles and tries `page=2` for the second batch, as he has done on other websites.

The beta List User Profiles endpoint, `GET /v1/user_profiles`, pages by cursor. A cursor is a string that the server hands back to mark the next page. The first request leaves out the `page` query parameter. Each response includes `next_page`, and that value goes into `page` on the following request:

```bash
curl -G https://api.anthropic.com/v1/user_profiles \
    --data-urlencode 'page=page_MjAyNS0wNS0xNFQwMDowMDowMFo=' \
    -H 'anthropic-version: 2026-10-21' \
    -H "Authorization: Bearer $ANTHROPIC_API_KEY"
```

Lukas replaces his counter with a loop that copies `next_page` from each response into the next call and ends when `next_page` is `null`.